**Q: I'm new to all this and always skimmed past auto-renewal wording. Surely the contract-review sample treats it as a minor note?**

Actually it ranks it as a red flag, the category to push back on before signing. In the worked SaaS example for the contract-review skill in Anthropic's Small Business plugin, the agreement renews for successive one-year terms unless a party gives written notice of non-renewal no less than 60 days before the current term ends. Missing that window commits the customer to another year, and the example notes this is easy to overlook on a USD 2,400/year contract. It advises asking the vendor to reduce the opt-out to 30 days or to take on an obligation to send a reminder. As an alternative, it says to calendar the opt-out deadline right away.